An email or web page that the Claude Duet research preview opens may carry text intended to mislead it. Claude Duet, which runs on Claude Opus 5.5, is built to take its direction from your requests and to handle outside content as information. That protection is imperfect, as every defense is, and this is part of why you must approve consequential actions such as payments or outgoing messages. The attack is called prompt injection.